**Document-by-document processing in `ContextualVectorDB`**

Document-by-document processing is the ordering that `ContextualVectorDB` uses in the Claude Cookbook guide "Enhancing RAG with Contextual Retrieval" (September 13, 2024). The Python code loops over each document and, inside that loop, over the document's chunks, submitting one context-generation task per chunk. Every request for a chunk includes the full document marked for prompt caching, so keeping a document's chunks together maximizes cache hits when generating contextual embeddings.

```python
with ThreadPoolExecutor(max_workers=parallel_threads) as executor:
    futures = []
    for doc in dataset:
        for chunk in doc["chunks"]:
            futures.append(executor.submit(process_chunk, doc, chunk))
```